Reinstalling is not a way to escape the per-use confirmation on 11 tools that let Claude send email or Teams messages, manage calendar events, or set automatic replies. When a Team or Enterprise organization removes the connector and adds it back, the first install date is usually retained and the limit remains. A first-time addition after November 9, 2026 comes without the limit, and even that exception fails for organizations with HIPAA enabled. This is how the Microsoft 365 connector in Claude treats its 11 limited write tools.